"Opus 5.5 for Work" is an on-demand webinar from Anthropic, hosted on claude.com, about using Claude Opus 5.5 on the job. Its page announced that Opus 5.5 was now available and called it "our most capable Opus model for everyday work." In the session, Anthropic's team looks at what changed in the model and shows practical use cases that viewers can start with. The featured speakers are Amelia Pedone (Customer Success), Nathan Wu (Applied AI) and Nicholas Lin (Head of Product for Financial Services), all of Anthropic.